**Design note: spending caps, alerts and session cleanup for Managed Agents**

*Scope.* This note covers how a team running agents on Claude Managed Agents (beta) limits, watches and removes sessions.

*Spending cap.* Every session and every deployment gets a `budget` (`Budget` in the C# and Go SDKs). We size it to what we expect a run to cost. The amount is expressed in cents, so "500" means $5.

*Alerts.* Webhooks drive an alert in three cases: a session goes idle, a session reaches its budget, or a session terminates. For an idle session, we also check why it went idle.

*Offline review.* This safeguard is optional, and it is a job that we run ourselves. On a schedule, it reads the events of each session that went idle or terminated, so that every such transcript gets a review.

*Retention.* Sessions are stateful resources, and a transcript persists until someone deletes it. Managed Agents is not eligible for zero data retention (ZDR), with one exception: self-hosted Managed Agents under Legacy ZDR. Our practice therefore has two parts. Events that we want to keep are stored in our own logs. Sessions that we no longer need are deleted.

*Order of work.* For our own pipeline, we let the review job read a session's events and copy the wanted events into our logs before we delete that session.

*Open item.* If we move to Amazon Bedrock, we need to recheck this design, since some Managed Agents security settings are not available there or have different defaults.